**Seeing what Claude has scheduled in a channel**

After scheduling a recurring task in Claude Tag, you will want to verify that Claude understood it as intended. At other times you may simply need to know what is already running in a channel. Both needs are met by listing the channel's routines, which is Claude Tag's word for these scheduled tasks. Ask "@Claude what routines do you have set up in this channel?" or send the short form:

```
@Claude !scheduled
```